**Headers of the Get Session endpoint**

Get Session (`GET /v1/sessions/{session_id}`), the beta Claude API endpoint for retrieving a Managed Agents session, lists three request headers, and each of them is marked optional:

- `anthropic-version`: a string
- `anthropic-beta`: an array of AnthropicBeta values
- `anthropic-workspace-id`: a string

Only `anthropic-beta` is typed as an array; the other two take a plain string.